**`ChatOptions.Temperature`, `TopK`, and `TopP` with the Anthropic C# SDK**

`ChatOptions.Temperature`, `ChatOptions.TopK`, and `ChatOptions.TopP` are sampling options that C# code can set when calling an `IChatClient`. In v13 of the Anthropic C# SDK (the `Anthropic` package at 13.0.0, the first to use Claude API version `2026-10-21`), the `IChatClient` adapters created with `AsIChatClient()` ignore all three. The change accompanies the removal of sampling parameters.